A moving company's dispatch app treats every broken calendar connection the same way and texts the crew lead to log in again. Half of those texts prove pointless because the connection recovers unaided.

Claude Managed Agents (beta) can tell the cases apart. When an `mcp_oauth` credential, the OAuth token stored in a user's vault, fails to refresh, `mcp_oauth_validate` returns a top-level `status` that says what to do next. In Python:

```python
validation = client.beta.vaults.credentials.mcp_oauth_validate(
    credential.id,
    vault_id=vault.id,
)
print(validation.status)  # "valid", "invalid", or "unknown"
```

Only `invalid` justifies the text message: the grant is gone or the OAuth server rejected the refresh with a 4xx, so the end user must re-authorize. `unknown` marks a transient error (a 5xx, a 429 or a network failure), and the app should wait and retry. `valid` means the token works and nothing needs doing.